Manual extended thinking is the form of thinking in which the request names a token budget. The Claude API offers it for models older than Opus 4.6 and Sonnet 4.6; newer models use adaptive thinking. Two limits apply to `budget_tokens`: it cannot be under 1024, and it must be smaller than `max_tokens`. In this Anthropic Ruby SDK example, `older_model` holds the ID of such an earlier model.

```ruby
client.messages.create(
  model: older_model,
  max_tokens: 16000,
  thinking: { type: "enabled", budget_tokens: 4096 },
  messages: [{ role: "user", content: "Solve: 27 * 453" }]
)
```